A junior developer named Amara keeps getting review notes such as "check the loop in the parser," and she loses time searching a large file for the lines in question. She would like feedback that points to the precise spot.

Comments from the Code Review plugin, available in the Claude marketplace on claude.com, are written to do that. They include direct GitHub links, and those links carry full SHA hashes (the complete identifiers of git commits) along with line number ranges. The purpose is easy navigation to the exact code in question. When `/code-review` has run on her PR branch and posted its feedback to GitHub, Amara can open a comment, follow its link, and arrive at the range of lines that the finding concerns.